**If I never set effort, do all Claude models use the same level? I swap model IDs a lot and assumed nothing else changed.**

The default varies by model, so swapping IDs can change the effort in use. Effort is the parameter that steers how much a model with adaptive thinking thinks. Its defaults on the Claude API are:

| Default | Models |
| :-- | :-- |
| `high` | Claude Mythos 5.1, Claude Fable 5.2 |
| `medium` | Claude Opus 5.6, Claude Sonnet 5.6, Claude Haiku 5.5 |

Going from Claude Sonnet 5.6 to Claude Mythos 5.1 (verified organizations only) with effort unset moves you from `medium` to `high`. One more case matters when swapping: a model with no listed default effort doesn't support the effort parameter at all.